# Worked example: answering a counterparty's markup in Claude for Word

A lawyer receives a services agreement back from the other side with tracked changes throughout. She opens it in Word with Claude for Word, the add-in that is generally available on Pro, Max, Team, and Enterprise plans.

**Triage the redlines.** Claude for Word can read a counterparty's tracked changes and summarize them. She asks, "Summarize what the other side changed and flag anything that's worth discussing." She could also have the changes grouped by severity, or ask, "Which of these redlines are dealbreakers?"

**Check a term.** Next she types, "What's the liability cap and is it mutual?" The answer carries clickable citations, and one click takes her directly to the referenced section so that she can read the wording herself.

**Draft a counterproposal.** She enters tracked changes mode, in which Claude's edits arrive as tracked revisions, and asks, "Rewrite section 4.2 to cap damages at 12 months of fees, and make it mutual." The old language shows as a deletion and the new language as an insertion in Word's native review pane. She reviews each edit before accepting it.

**Clear the comments.** A colleague has left comments on the draft, so she writes, "Work through my open comments." Claude identifies the text that each thread is anchored to, takes the threads one by one, edits the anchored passage, and posts a reply explaining what it did.

**Verify against firm positions.** Claude recognizes multi-level legal numbering, defined terms, cross-references, and standard contract structures. She still compares its output with the deal's specific requirements and her firm's standard positions before the document goes back out.